When Claude works inside a merchant's e-commerce ERP, what it can view or modify is limited to what the requesting user could already view or modify there, the product's listing claims. The mechanism is OAuth authorization: requests are made as whoever is signed in, so that person's record rules, model access and permissions apply. This access design is stated on the Claude marketplace page for the Fulfil connector.